**Q: I archive my important Claude Code sessions so they're kept for good. That protects them from cleanup, right?**

No. Archiving a session from the Claude Code CLI session picker (`Ctrl+E`, offered when the keyboard hints show `ctrl+e`) hides it from the list, but it doesn't preserve anything. Claude Code still deletes an archived session's transcript, the local file that stores the conversation, under the retention sweep rules. The 30-day retention period is changed with `cleanupPeriodDays` in `settings.json`.

Archiving also affects `claude --continue`, which normally reopens the most recent session in the current directory. With feature-flag fetching on, `claude --continue` skips a session that you archived from the picker until you bring the session back or send it a message.